The newest release of Omar's calendar server was `2.0.0`. A teammate then shipped a fix for the old line and labeled it `v1.0`, and now the older code shows up as the most recent release. This is a known pitfall of the MCP Registry, the preview-stage registry for Model Context Protocol (MCP) servers. The registry sorts versions by parsing them as semantic versions, the semver.org format. If a server has been using semantic version strings and then publishes one that does not conform, the new version is marked "latest" even when it would otherwise sort before the existing ones. Published versions cannot be edited, so Omar's team should write every future `version` in `server.json` in semantic form, for example `1.0.1`.